`deploy_voyage_code_2_sagemaker.ipynb` is a notebook in the voyage-ai/voyageai-aws GitHub repository. The Claude Cookbooks embeddings guide recommends it for the deployment step that follows subscribing to a Voyage AI model package on AWS Marketplace. It is meant to be used in SageMaker Studio: the user creates a JupyterLab space, uploads the notebook to it, and continues the deployment from there.